To save resources, a backend developer considers running several agent sessions inside one long-lived container. The docker-memory demo in Anthropic's claude-quickstarts repository deliberately avoids that, because one container per session is what keeps memories apart.

A memory store mounts at a fixed path derived from its name, such as `/mnt/memory/user-preferences`, and the agent addresses that exact path. Two sessions sharing one filesystem would therefore read and overwrite each other's directory. A fresh container gives each session its own mount, and that mount is clean even after a crash. The developer keeps the demo's design: the host poller claims a session, `on-work.sh` starts a new `--rm` container for it, and the container downloads the store into a directory that no other session touches.